Anthropic's Privacy Policy, published at https://www.anthropic.com/legal/privacy, describes how Anthropic handles data it receives. It is relevant to Claude Desktop on 3P (third-party mode) because the Claude Desktop application sends Anthropic operational telemetry, made up of crash reports and product analytics, by default. An organization managed from the Enterprise Admin Console can also turn on usage analytics, which sends Anthropic session, token, and estimated-cost counts.